# Briefing: Bash Code Execution Output and Error Identifiers in the Claude Messages API

**Subject.** The Claude Messages API defines types for the output of bash code execution, a set of error codes for bash code execution tool results, and a separate error details object for a limit on available tools.

**Output.** Two objects describe bash code execution output, and they have matching fields. `BashCodeExecutionOutputBlock` carries `type: "bash_code_execution_output"` together with a string `file_id`. Its request counterpart, `BashCodeExecutionOutputBlockParam`, carries the same pair. With an illustrative `file_id`, either one looks like this:

```json
{ "type": "bash_code_execution_output", "file_id": "example-file" }
```

**Tool result errors.** The type `BashCodeExecutionToolResultErrorCode` is a string that takes one of exactly five values:

1. `"invalid_tool_input"`
2. `"unavailable"`
3. `"too_many_requests"`
4. `"execution_time_exceeded"`
5. `"output_file_too_large"`

Code that branches on this type covers every defined case once it handles those five strings.

**A distinct error object.** `AvailableToolsLimitExceededErrorDetails` is its own object, and its one field, `error_code`, is fixed:

```json
{ "error_code": "available_tools_limit_exceeded" }
```

**Point to keep straight.** The string `"available_tools_limit_exceeded"` is not among the five values of `BashCodeExecutionToolResultErrorCode`. It resembles `"unavailable"` and `"execution_time_exceeded"` in its wording, but it belongs to `AvailableToolsLimitExceededErrorDetails`, while those two belong to the bash error code type.